**How to structure a request handler for Claude with MCP tools**

This guide outlines what your application's server does when it answers a user through Claude and the Model Context Protocol (MCP). It assumes your server has an MCP client connected to an MCP server, which is the component that provides tools. The running example is a GitHub MCP server and the question "What repositories do I have?"

**Receive the query and collect the tools.** When the question arrives, ask the MCP client which tools are available. The client puts that question to the MCP server as a `ListToolsRequest`, and the list returns in a `ListToolsResult`.

**Send the first request to Claude.** Include both the user's query and the available tools. In this example, Claude decides that it needs to call a tool to answer.

**Run the tool Claude specified.** Ask the MCP client to execute it. The client sends a `CallToolRequest`, the message that asks an MCP server to run one specific tool with given arguments. The MCP server calls the GitHub API, and the repository data comes back in a `CallToolResult`.

**Return the results to Claude.** The flow continues after the tool finishes. Send the tool results from your server to Claude, which formulates a final answer using the repository data.

**Reply to the user.** Your server delivers Claude's response to the person who asked.